`scripts/` is the folder that holds the renderer scripts of the k12-lesson-differentiation skill in Anthropic's anthropics/k12-teacher-skills repository, including `render_all.sh`. The skill tells Claude in bold: "Do not open, cat, head, or grep the renderer scripts". The rule covers everything in `scripts/`, and the reason given is that the skill's Word-path instructions already specify the scripts' behavior fully.